`/code-review ultra` is the Claude Code command that escalates a code review to ultrareview. Plain `/code-review` reviews your branch's changes locally, in your own session, while ultrareview is a deeper review that runs in the cloud.

```text
/code-review ultra
```

Ultrareview requires that you authenticate with a claude.ai account, and it has other requirements as well. It isn't available on Amazon Bedrock, Google Cloud's Agent Platform, or Microsoft Foundry, where the command runs a local review instead. Organizations with Zero Data Retention, the HIPAA configuration applied to Claude Code and Cowork, or customer-managed encryption keys can't run it.